**Which headers can I put on a beta create-message request to the Claude API?**

The beta Create a Message endpoint, `POST /v1/messages`, lists four headers, and each of them is optional:

- `anthropic-version`, a string
- `anthropic-beta`, an array of beta values
- `anthropic-user-profile-id`, a string
- `anthropic-workspace-id`, a string

Watch the types. Three of the four take a single string, while `anthropic-beta` is the one defined as an array. These headers are separate from the body parameters such as `max_tokens` and `messages`, which describe how much to generate and the conversation itself.